**A tool description that grew during cleanup**

Imagine reviewing a Claude API agent's prompt to cut input tokens and finding that one tool's description came out longer. That can happen when the tool was under-described to begin with. The review in question is a prompt audit, applied to instructions, skills and tool descriptions that were written for older models. It belongs among the trimming techniques, but since it may add text as well as remove it, the resulting diff needs its own timing measurement.